An engineering manager is writing onboarding notes for new hires who will use Claude Code. He is deciding whether to describe the feature that lets Claude script its tool calls as a standard part of the team's workflow.

He should describe it with caution. The feature is Code Mode, in which Claude writes JavaScript that makes several tool calls in one step, and Anthropic announced it on November 12, 2026 as an experimental opt-in. Code Mode is off by default, so a new hire will not have it until they turn it on. It also may change or be removed in any release.

Accurate notes would therefore say that Code Mode must be enabled deliberately, with `CLAUDE_CODE_EXPERIMENTAL_CODE_MODE=1` on version 2.1.323 or later, and that a later Claude Code release may alter or drop it.